**Are managed agents limited to Anthropic's cloud?**

*The name "Claude Managed Agents" made me conclude that tools always run on Anthropic's side. We have machines of our own that we'd like to use. Is that ruled out?*

It isn't. Where an agent runs is set by its environment, the object that defines the sandbox for a session, and there are two kinds. A cloud environment gives you an Anthropic-managed sandbox and is requested with `"type": "cloud"` in the environment's config. A self-hosted sandbox runs the tools on your own infrastructure, which matches what you describe. The session picks up its sandbox by referencing the environment's ID. Claude Managed Agents is currently a beta feature.